A single Enterprise Admin API key scope can show a Claude Enterprise organization's security posture, effective settings and metadata such as names, types, roles and groups, while also reaching all `GET` endpoints of the Plugins API and, in beta, of the Connectors API. That scope is `read:compliance_org_data`, and it requires the Compliance API to be on.